The routes behind the IAM permission `environments.processWork` on Claude Models on Google Cloud (Anthropic managed) are the ones a self-hosted sandbox worker uses to handle an environment's work items:

- Poll: `GET /v1/environments/{environment_id}/work/poll`
- Update: `POST /v1/environments/{environment_id}/work/{work_id}`
- Acknowledge: `POST /v1/environments/{environment_id}/work/{work_id}/ack`
- Heartbeat: `POST /v1/environments/{environment_id}/work/{work_id}/heartbeat`
- Stop: `POST /v1/environments/{environment_id}/work/{work_id}/stop`

It is distinct from `environments.update`, and the predefined roles that include it are `roles/claude.admin` and `roles/claude.user`, not `roles/claude.viewer`.